**I've worked as a financial advisor for years and I use the CAIS platform. My understanding is that CAISey is aimed at people like me who need to compare alternative products. Correct? And where does its information come from?**

That's correct. CAISey, a tool embedded in the CAIS platform and listed in the Claude marketplace, is meant for financial advisors who are CAIS platform users. Its listing says it helps those advisors quickly evaluate and compare alternative investment products available on the CAIS platform. As for where the content originates, the listing says CAISey uses plain-language information drawn from materials made available by asset managers. The products it covers are the ones available on CAIS.